**Partial output that announces itself as partial**

An incomplete answer could be mistaken for a finished one if it arrived unmarked. Anthropic's Python orchestration mode example, which runs parallel subagents on the Claude API, keeps whatever text a subagent managed to write and labels it. After a blank line, the returned string ends with "(warning: subagent response was truncated at max_tokens)", so the code or agent reading it knows that content is missing. The subagent's loop ends at that point. `run_subagent` adds the label whenever `response.stop_reason` equals `"max_tokens"`.